Tracking hiring through Claude involves tools whose names refer to applications and jobs: `get-job-summaries`, `get-applications`, `get-application-details` and `create-application-comment`. For time off there is a tool called `create-time-off-request`. These five names come from the tool list of the BambooHR connection, as published on its page in the Claude marketplace.